**I assumed the recommendations in the legal plugin's incident brief were an unordered set of bullets and the last thing in the report. Is that so?**

No on both counts. In the incident brief from the `/brief` skill of Anthropic's legal plugin, Recommended Immediate Actions is a numbered list with the most urgent action first, and two more sections follow it:

```
### Recommended Immediate Actions
1. [Most urgent action]
2. [Second priority]
3. [etc.]

### Information Gaps
[What is not yet known and needs to be determined]

### Sources Checked
[What was searched and what was not available]
```

"Information Gaps" records what is still unknown and has to be determined. "Sources Checked" closes the brief with what was searched and what was unavailable.